# Code review: blocking Microsoft 365 write tools in Claude Desktop on 3P

**Change description:** "Makes the remote Microsoft 365 connector read-only for the company."

The change adds this entry to `managedMcpServers`, a setting in Claude Desktop's managed configuration:

```json
{
  "name": "m365",
  "url": "https://microsoft365.mcp.claude.com/mcp",
  "transport": "http",
  "oauth": {
    "clientId": "APPLICATION_CLIENT_ID_FROM_STEP_2",
    "tenantId": "DIRECTORY_TENANT_ID",
    "scope": "api://07c030f6-5743-41b7-ba00-0a6e85f37c17/access_as_user offline_access"
  },
  "toolPolicy": {
    "outlook_send_mail": "blocked",
    "outlook_create_event": "blocked",
    "sharepoint_upload_file": "blocked"
  }
}
```

**Comment 1: the shape is right.** Write tools are blocked by setting each one to `"blocked"` in the `toolPolicy` of the `m365` entry. Before deployment, replace `clientId` with the client ID of the app registration in our own Microsoft Entra tenant, and `tenantId` with our Directory (tenant) ID.

**Comment 2: the list is incomplete.** These lines cover three write tools only: sending mail, creating events, and uploading SharePoint files. Anthropic's Microsoft 365 connector security guide gives every write tool's name and the scope it needs. Add a line for each remaining tool.

**Comment 3: the description overstates the effect.** On a device that has this entry, Claude Desktop drops each blocked tool from Claude's session, and connector settings show the tool as blocked by the organization. The scopes approved in Entra stay as they were, so the same person can still take write actions from a device without the block. Pair this change with an Entra control, such as revoking the write scopes for the tenant, to limit the account itself.

**Comment 4: exceptions go by device.** If one team should keep its write tools, use the device-management tool to send that team's devices the entry without the blocks, and keep the blocks everywhere else. That team's users still need the matching write scopes approved in Entra.